A front-end developer named Luis is trying his first agent script. He pasted a short loop into a plain `.ts` file in a fresh project, with no wrapping function, and wants to know what setup it needs before it will run.

His Claude Agent SDK script in TypeScript looks like this:

```typescript
import { query } from "@anthropic-ai/claude-agent-sdk";

for await (const message of query({
  prompt: "Summarize the files in this directory",
  options: { cwd: "/work/session-a" },
})) {
  console.log(message);
}
```

The `for await` loop sits at the outermost level of the file rather than inside an async function, which is called top-level `await`. A script written this way needs one of two setups. Luis can save the file with the `.mts` extension, or he can set `"type": "module"` in his `package.json`. Either one is enough, so renaming the file is a change he can make without editing the project configuration.